Reorganizing an agent's stored memory is a task that Claude Managed Agents can perform as a job. The job reads an existing memory store (the text documents an agent uses to carry information across sessions) along with past session transcripts. What it writes is a new store with a reorganized layout of that memory. The feature is called Dreams.